**Fallback from Claude Haiku 5.5 to Claude Haiku 4.5 mid-conversation: will the thinking blocks break the request?**

They won't cause an error, but their reasoning doesn't carry over. Thinking blocks are the content blocks in which a model's reasoning travels through a Messages API conversation, and Claude Haiku 4.5 is unable to read the ones that Claude Haiku 5.5 produces. The API handles the mismatch by dropping those blocks from any request to Claude Haiku 4.5, and it returns no error for doing so. Your fallback should keep sending the conversation's whole history. The opposite switch, from Claude Haiku 4.5 to Claude Haiku 5.5, does keep the reasoning.